Between shoots, the owner of a photography studio chases late payments, guesses at the current numbers, and sorts a shoebox of staff receipts. Partner statements in Anthropic's announcement of new Claude for Small Business integrations describe three finance tools that address these chores.

The Stripe statement says owners can delegate more day-to-day financial work, such as monitoring cash flow and following up on invoices, "while staying in control of every decision." The Xero statement says owners get "a real-time source of truth on their numbers right in the conversation," so they can make better-informed decisions and have deeper conversations with their advisors. The Expensify statement says it codes and matches transactions the moment they hit, catches anything outside policy before it becomes a problem, and hands over books ready to close at month-end. Each claim comes from the partner concerned.